Switching a Claude API integration from Anthropic's `xlsx` Skill to one your team uploaded through the Skills API does not call for a new mechanism. Pre-built Agent Skills (`pptx`, `xlsx`, `docx`, `pdf`) and custom ones work identically: the request names the Skill by `type` and `skill_id`, and it includes the code execution tool that Skills require. The place in a Messages API request where those `type` and `skill_id` values go is `container.skills`.